**All five of our Premium seats on the Claude Team plan are in use. I want User A and User B to trade places, Premium for Standard, without paying for a sixth. Possible?**

Yes, using the "No seat assigned" tier, which takes someone off a seat temporarily without removing them from your organization. With User A on Premium and User B on Standard, make three tier changes in this order:

1. Set User A to "No seat assigned," which frees one Premium seat.
2. Set User B to "Premium," filling the seat you just opened.
3. Set User A to "Standard."

Don't stop after the second step, because User A can't use Claude while they have no seat.